Three different scripts at a science museum launch the same visitor-guide agent, and each carries its own pasted copy of the settings. Last week someone edited the instructions in one script and forgot the other two, so the kiosk and the phone app now answer differently.

Claude Managed Agents addresses this with agent configurations. An agent configuration bundles the model, system prompt, tools, MCP servers and skills that a session runs, and it is both reusable and versioned. The museum defines the guide once, and sessions for the kiosk and the app run that configuration. The exhibit curator, who prefers not to edit scripts, can use the Console agent builder, a visual interface in the Claude Console for creating, configuring and testing agents.